**My research agent read dozens of pages, yet `input_tokens` says a few hundred. Is usage reporting broken?**

No. With prompt caching on in the Messages API, `usage.input_tokens` counts only the uncached billed input. Most of the context the model actually processed arrives as cache reads, which are reported separately in `usage.cache_read_input_tokens`. The Claude Cookbook's agentic search demo shows the effect: across three questions run with `claude-sonnet-5-5`, the totals were just 624 input tokens against 21,863 output tokens. A separate single-question run in the same notebook logged 130 input tokens beside 39,703 cache-read tokens. To see how much context your agent consumed, read the cache field as well, because `input_tokens` alone understates it heavily.